Fix and Report close out `/claude-api preserved-thinking-migration`, the `claude-api` skill subcommand in Claude Code that deals with history edits invalidating `thinking` blocks. During Fix, every edit to the `system` prompt, `tools`, or earlier messages is replaced with the matching pattern from the guide "Change tools or instructions without failing the prefix check", and the skill measures again after each replacement. Report then summarizes each cause, the change made for it, and the counts before and after.